**Worked example: finding your own terminated sessions from one week**

A developer using Managed Agents on Amazon Bedrock wants every session she created from March 9 through March 15, 2026 whose status is `terminated`, including any that were archived. She uses List Sessions (`GET /anthropic/v1/sessions`), a beta endpoint of the Claude API, and builds the query one filter at a time.

**Ownership.** By default the list is not limited to the caller's sessions, because `created_by_me` is false. She sets `created_by_me=true`.

**Time window.** Four date-time parameters bound the creation time. `created_at[gt]` and `created_at[lt]` exclude the boundary instant, while `created_at[gte]` and `created_at[lte]` include it. She wants the first instant of March 9 in and the first instant of March 16 out, so she combines `created_at[gte]` with `created_at[lt]`.

**Status.** The `statuses[]` parameter takes `rescheduling`, `running`, `idle` or `terminated`. She needs one value. Adding a second `statuses[]=idle` would widen the match to sessions in either status.

**Archive.** A default request skips archived sessions, so she adds `include_archived=true`.

The assembled request, split across lines for readability:

```
GET /anthropic/v1/sessions
    ?created_by_me=true
    &created_at[gte]=2026-03-09T00:00:00Z
    &created_at[lt]=2026-03-16T00:00:00Z
    &statuses[]=terminated
    &include_archived=true
```

In the `data` array that comes back, each item has `"status": "terminated"` and `"created_by_me": true`. That per-item flag is relative to whoever sends the list request, so a different caller listing the same session would see false. To split archived sessions from the rest, she reads `archived_at`, which is null on sessions that have not been archived and otherwise records when archiving happened.